**Q: Am I remembering correctly that Doctolib gave Claude Code to all of its engineers, not just a pilot group?**

You are. Anthropic's December 9, 2025 article "How enterprises are building AI agents in 2026" says that Doctolib, its healthcare example, rolled out Claude Code across its entire engineering team. The article reports two outcomes from that rollout. Doctolib replaced legacy testing infrastructure in hours instead of weeks, and it shipped features 40% faster. Anthropic names Claude Code in the same article as one of the tools that help teams move from prototype to production faster.